**`cma-values.yaml` in the final gateway installation step**

`cma-values.yaml` carries the sandboxes' side of the egress gateway (the proxy between sandboxes and the internet) for self-hosted Claude Managed Agents on Kubernetes. Edit it as shown, substituting your gateway address, Service names, and API endpoint, and keep its other `egress` values:

```yaml
egress:
  mode: gateway
  gateway:
    serviceIP: 34.118.224.53
    serverService: cma-server
    serverEgressService: cma-server-egress
    apiServerCIDRs:
      - 203.0.113.10/32
```

Then apply the file:

```bash
helm upgrade cma kubernetes/chart --namespace cma -f cma-values.yaml --wait
```